**Q: Claude Code in auto mode wouldn't run an install one-liner that pipes curl into bash. Is that a bug?**

No, it's the default behavior. In auto mode, a classifier model reviews Claude's actions in your place, and downloading code and executing it, as `curl | bash` does, is on its default block list.

Two other categories on that list are worth knowing. The classifier blocks sending sensitive data to external endpoints. It also blocks running a command with a flag that disarms a safety guard, and `--insecure` is the standard example.

Ordinary network and install work isn't caught by these rules. Read-only HTTP requests are allowed by default, and so is installing dependencies that your lock files or manifests declare.